Seed documents, Outputs, Workflow and Integrations are the last four sections of the clinic profile that `/legal-clinic:customize` lists in Anthropic's legal-clinic plugin. Seed documents include the clinic handbook, jurisdiction rules, template letters, sample memos and form libraries. Outputs covers the supervisor guide format, client letter templates and memo scaffolds. Workflow covers case directories, the deadline tracker location and the review queue channel. Integrations covers the status of document storage, Slack and court e-filing, together with fallbacks.